An engineer at a furniture manufacturer has been exporting inventory spreadsheets and pasting them into prompts, because the stock system's MCP server lives on the factory network. His tunnel stack, the software that connects that network to an MCP tunnel, is now running, and he wants an agent to query stock directly.

MCP tunnels are in research preview on Claude Platform. Once the stack is running, a tunneled MCP server can be added to an agent while creating a Claude Managed Agents session.

He opens the **Sessions** page of the Claude Console at `platform.claude.com/sessions`. Tunnels are workspace-scoped, so he uses the workspace picker in the sidebar to select the workspace that holds his tunnel, then clicks **Create session**. The dialog box that opens is where he adds the server to a new agent. If he later builds the feature on the Messages API instead, the same tunneled servers can be called from there.